**Getting a session thread's events as a paginated list in Go**

When a Go application wants the events of a particular thread in a beta session as a list rather than a stream, the request is GET /v1/sessions/{session_id}/threads/{thread_id}/events. Each element is an `anthropic.BetaManagedAgentsSessionEventUnion`, the same type that session-level event listing uses, and the elements come wrapped in a `*pagination.PageCursor`. The Anthropic Go SDK method that performs this request is `client.Beta.Sessions.Threads.Events.List`.

```go
client.Beta.Sessions.Threads.Events.List(ctx context.Context, threadID string, params anthropic.BetaSessionThreadEventListParams) (*pagination.PageCursor[anthropic.BetaManagedAgentsSessionEventUnion], error)
```